The project ID is the value that Claude Platform's Verification Portal expects when you re-enter a Google Cloud project that is already linked. This comes up after a refresh fails with “Couldn’t verify access” and you click **Link account** to grant the access again. The **Linked accounts** page lists a number for the project, but that number isn't what belongs in the field.